**My Claude Code channel's permission prompts just say "Run shell command." How am I supposed to know what I'm approving?**

You're probably showing only the `description` field. In a relayed permission request, `description` is a summary of the call, and for Bash it can be just "Run shell command" with no detail about the command. The actual arguments arrive in `input_preview`, which for Bash holds the command itself.

Render `input_preview` whenever your message has room:

```ts
`Claude wants to run ${params.tool_name}: ${params.description}\n` +
`${params.input_preview}\n\n`
```

You can drop it if you only have space for a one-line message, but then the approver may see no command at all. Treat both fields as untrusted. Claude Code channels, including permission relay, are in research preview.